**`/deck-check` in Claude for PowerPoint**

`/deck-check` is an example of a Skill that can be invoked directly in Claude for PowerPoint, one of the Claude for M365 add-ins. A Skill is a reusable task recipe. To run it, type `/` in the sidebar, which shows the Skills available for PowerPoint, and select `/deck-check`. Skills that aren't relevant to PowerPoint are excluded from that list.